A supplier quality coordinator asks for a corrective action report on a rejected lot and wonders what could stop it from being written.

In Anthropic's Claude for Manufacturing plugin, the root-cause-capa skill drafts that report as an 8D, organized in sections D1 to D8, from the NCR (the nonconformance record). Two conditions block the 8D, and nothing else does. The first is that the NCR has no cited requirement, which means `requirement_cited` is null with `requirement_not_locatable` true. The second is that the NCR's `approval_state` is not approved.

When either applies, the skill tells Claude to state which condition blocked the 8D. The coordinator does not leave empty-handed, because Claude still produces the ranked candidate causes and the evidence appendix as a draft. The same NCR gives the same outcome every run.